The build kit of the launch-your-agent skill mirrors the brain / hands / session architecture of Claude Managed Agents one-to-one, with each part tied to files and to cards on the `agent-overview.html` page. The brain (model plus harness) becomes `agent.json` and shows up as the Agent, Tools and Skills cards. The hands, meaning packages and networking, become `environment.json` and the Environment card. The session, each run started by the founder, a cron or their app, becomes `LAUNCH.md` / `deployment.json` and the Deployment card.